OpenTelemetry traces from the Claude API and the Anthropic SDK serve several practical jobs. They help debug requests that failed or ran slowly, they track token spend and latency, and they supply real traffic for building evals. Each Claude request can also appear within the application's own traces, where it is linked to the user or feature that sent it.